A quality assurance lead has inherited a codebase with thin documentation and patchy tests. Her colleagues talk about AI tools as a way to produce new code, and she wants to know whether another company has put one to work on the tasks she worries about.

Anthropic's customer case study on Travelers, "Deepening risk expertise through AI," reports that Claude Code advances modern engineering practices at the company. It lists the practices included: code generation and analysis, documentation, and testing. Two of those, documentation and testing, are the gaps in her project. The case study sets this within a wider effort in which Travelers is integrating AI across discovery, design, build, test and deployment.

When she raises the example with her team, she names Claude Code as the tool and Anthropic as the party making the claim.